**Worked example: a re-engagement list from Common Room attribution**

The figures here are hypothetical, and the steps are those of the roi-attribution skill in Common Room's partner-built plugin, found in Anthropic's knowledge-work-plugins repository.

Suppose a sales manager asks which accounts the team added to outreach sequences in September went on to open an opportunity. The attribution covers 130 accounts and finds that 12 opened one and 118 did not.

Both groups resemble lists that the skill names as worth saving. The 118 match its example of sequenced accounts that never opened an opportunity, which it describes as a re-engagement list. The 12 are close in kind to its other example, accounts that opened opportunities after the Job Change play, which it treats as a lookalike seed for prospecting. The manager chooses the 118.

Following the skill, Claude takes the domain of each matched Account record and queries `commonroom_list_objects` with objectType Organization to locate the corresponding organization in Common Room. Assume all 118 are found. After the manager approves, Claude creates the segment, the named list that will hold them.

Adding members is done with `commonroom_update_object`, which the skill limits to 100 organizations per call. The 118 therefore need two calls, for instance one with 100 organizations and one with the remaining 18.

The final duty is a report. The skill directs Claude to tell the manager what was added and to list anything that was rejected, giving the reason for each. If 116 organizations went in and 2 were refused, the manager would see the 116 confirmed and the 2 identified with their reasons.